A developer who previously built web agents is now automating an embroidery-design program on a desktop. She lets exceptions from her VNC wrapper propagate, expecting the SDK to strip directory names from them, and some of the messages run very long.

The beta computer toolset in Claude's Python and TypeScript SDKs (`BetaAbstractComputerToolset20260801`, the class for the computer use tool) does no such stripping. Local paths stay visible in a tool's error text and in the text a tool returns. Claude reads both, and each is cut at 4,096 characters.

The fix goes in her own tool methods. Each should catch exceptions from the wrapper and raise `ToolError` (throw it in TypeScript) with text she writes, such as a short statement that the click failed. She should also check successful return text for paths, since it isn't cleaned either.